Before flagging a client firm for no-retention handling, a developer of a building-specification writer reads the client's whole record and writes every field back, afraid of wiping other entries. Claude Platform doesn't require that. To offer zero data retention (ZDR) to an end customer, meaning a company that buys the product, mark them as eligible on their user profile with `POST /v1/user_profiles/{id}`. Set only the `efs_edc_20261119` key; other keys in `policy_attestations` stay as they are.

```json
{
  "policy_attestations": {
    "efs_edc_20261119": {
      "type": "list",
      "eligibility_list_id": "elst_011CZkZEw1jJdr7oATSiWoB2"
    }
  }
}
```

The `elst_` ID names the version of Anthropic's eligibility list that the firm was matched against. This is a beta call: the `anthropic-beta` header must contain `platform-efs-attestation-2026-11-05`, and it must not contain any beta whose name begins with `user-profiles-`.